A company that sells contract-drafting software serves Claude to law firms through Amazon Bedrock. Its onboarding script creates a separate Bedrock project for every firm that signs up, and an engineer wonders whether that step is needed for firms that declined to keep retained prompts in customer-controlled storage.

It isn't. The company is a platform for Enterprise Frontier Safeguards (EFS), the program that keeps retained prompts and responses in storage the customer controls. On Amazon Bedrock, each end customer who uses EFS is isolated in their own Bedrock project in the platform's AWS account. End customers who don't use EFS need no project at all.

The script can branch: create a project for EFS firms, and skip project creation for the others. A non-EFS firm still gets a user profile, which identifies it to Anthropic, and its requests carry only that profile's ID.